Waiting a few minutes and then retrying is the recommended response when Claude cannot reply because of high demand across all users. The system is working normally in this situation, and the pressure usually eases as demand changes over the course of the day. This temporary state is a capacity constraint, which is a different thing from an outage.